**Q: I'm drafting the rollout timeline for offering EFS from our Google Cloud project. Security says we restrict sharing by domain and run service perimeters. Can we sort that out as errors come up?**

Raise it before you begin. Domain-restricted sharing and VPC Service Controls can each block the setup of Enterprise Frontier Safeguards (EFS), the beta feature that stores retained prompts and responses in a Cloud Storage bucket in your own project. A platform on Claude Models on Google Cloud (Google managed) that uses either control should talk to its Anthropic account team first, so put that conversation at the start of the timeline. Your Google Cloud account team can help as well. For VPC Service Controls specifically, expect one concrete task: the perimeter must allow the EFS service accounts.